A difference of $0.00 is the last line of a bank reconciliation laid out the way Anthropic's finance plugin shows it. On the bank side, deposits in transit are added to the statement balance, outstanding checks are subtracted, and bank errors are added or subtracted, giving the adjusted bank balance. For the general ledger (GL), unrecorded interest or credits are added, unrecorded bank fees are subtracted, and GL errors are added or subtracted, giving the adjusted GL balance. This layout is the standard format of the plugin's `reconciliation` skill in anthropics/knowledge-work-plugins.